Halfway through testing a museum audio-guide app, Fatima taps an exhibit and her running Flutter app throws an error. She does not know which line caused it, and she wants both a repair and confirmation that the repair worked.

The dart-fix-runtime-errors skill, part of the Dart and Flutter plugin for Claude, is built for errors that occur while code runs. It uses get_runtime_errors and lsp, and it works in a set sequence. First it fetches an active stack trace, the chain of calls that led to the error. Then it locates the failing line and applies a fix. Finally it verifies the resolution via hot_reload. That last step matters for Fatima's second wish, because the skill does not end at editing the code: checking the result is part of it. The plugin is listed in the Claude plugin marketplace.